A volunteer coordinator at a community garden runs the season from shared boards, and he wonders which parts of that setup Claude can look at when he asks it a question.

The Claude marketplace listing for the Trello connector names eight read tools, each called after the kind of Trello item it covers:

```
trelloReadBoard
trelloReadCard
trelloReadChecklist
trelloReadInbox
trelloReadList
trelloReadMember
trelloReadPlanner
trelloReadWorkspace
```

By these names, reading spans boards, cards, checklists, the Inbox, lists, members, the Planner and workspaces. The eight belong to a set of 15 tools, which also includes trelloSearch and six write tools. He reaches them by asking Claude in ordinary words, since the Trello MCP server, once configured, lets Claude interact with boards, cards and tasks through natural language.